A finance partner is reviewing what the plant gets from an automated morning report. She assumes dollar losses appear only on days when a machine broke down and someone diagnosed it.

The `daily-production-report` skill in Anthropic's Claude for Manufacturing plugin names three metrics. The first is OEE visibility, where OEE is shown with availability, performance and quality separately. The second is supervisor hours: the skill says somebody spends 60 to 90 minutes before the morning meeting assembling the same report by hand. The third is downtime and scrap cost visibility.

On the third, her assumption is wrong. Step 5 of the skill prices both downtime and scrap on every run, not only when a breakdown diagnosis fed in. Pricing still depends on cost data: without a standard cost, scrap is reported in units, and without a downtime cost rate, downtime is stated as unpriced.